Lucía, a tech lead on a billing service, keeps leaving the same comments on merge requests that Claude opens from her GitLab pipeline: the team names things a certain way, and every change needs a test. She has started pasting those rules into each request by hand.

Claude Code for GitLab CI/CD (in beta, maintained by GitLab) offers a permanent home for them. A file called `CLAUDE.md`, placed at the root of the repository, is where a project defines its coding standards, its review criteria and any rules particular to that project. Claude reads it during runs and follows those conventions when it proposes changes.

Lucía commits a `CLAUDE.md` at the repository root with her naming rules and her testing requirement. Instructions that apply to only one task can still be passed to the job with the `-p` flag.